On Claude models with the prefix check, an edit to the system prompt or to `tools` can cause more than a prompt cache miss: the request may come back with a 400 error. Timing does not remove the risk, since the error can occur even at a natural break such as the first request after a compaction. The recommended route on these models is to send the change in `messages`, where the platform supports it. That includes adding a tool, through the beta add, remove, or turn off tools feature.